Print statements surround every Claude call in a hobbyist's Go program that writes care notes for houseplants: one line before the request, another after it. The author would rather have a proper record of each call show up in the terminal.

OpenTelemetry tracing in the Anthropic Go SDK covers this. A span is the trace record of one operation, and the `stdouttrace` exporter prints each span to the console. Build the exporter, wrap it in a tracer provider, defer its shutdown, register the provider and a propagator, and then create the client:

```go
exporter, err := stdouttrace.New(stdouttrace.WithPrettyPrint())
if err != nil {
    panic(err)
}
provider := sdktrace.NewTracerProvider(sdktrace.WithSyncer(exporter))
defer provider.Shutdown(ctx)
otel.SetTracerProvider(provider)
otel.SetTextMapPropagator(propagation.TraceContext{})

client := anthropic.NewClient()
```

All of this must run before the first call that should be traced. The propagator line is needed because OpenTelemetry for Go registers none by default.